**What you sent and what went out may need a side-by-side look**

An engineer routes calls to Claude Opus 5.6, a model with preserved thinking, through a company gateway. A sensible step is to take a request as the application created it and compare it with the request the gateway transmits. The same comparison applies when a proxy or a library is in the path. It is worth doing because of the Claude API's prefix check, which fails when the content ahead of a returned thinking block has changed.